**My shop has no health plan or anything like that yet. Should I leave the benefits paragraph in the Small Business plugin's offer letter anyway, so it looks complete?**

No, remove it. The offer letter template in the job-post-builder skill of Anthropic's Small Business plugin says to delete the whole Benefits section when the employer has named no benefits program. Its reasoning is that having none is common for a small business, and that "an unedited paragraph promising one is a promise the owner did not make."

An employer that does have a program keeps the section and lists 3–5 key benefits. The template's examples are medical/dental/vision insurance, a 401(k) with employer match and paid parental leave. The section also tells the candidate that full details will be provided during onboarding.